**Merge into existing and Keep separate**

**Merge into existing** and **Keep separate** are the two ways Claude Desktop on third-party (3P) resolves an imported project that has the same name as a project you already have. **Merge into existing** moves the imported chats and sessions into your existing project and removes the duplicate. **Keep separate** leaves both projects where they are. The imported project then keeps a numbered name, for instance **Northwind (1)**, and Claude Desktop no longer offers to merge it.